**Q: One of our Monta chargers keeps stopping mid-session. If I ask Claude about it with the Monta plugin installed, Claude has to work out the cause alone, doesn't it?**

It doesn't have to. The Monta plugin for Claude includes a skill called `monta-charger-troubleshooting`, and that skill finds out why a Monta charge point is failing by asking Monta AI about it. A charger that keeps stopping is one of the cases its description names. The skill is meant for questions about why a charger, charge point or charging station fails, won't charge, keeps stopping or delivers no energy. The plugin's `/diagnose` command also puts the question to Monta AI.